**Q: What's "interleaved thinking," and do I have any influence over it, or only over the reasoning before the first reply?**

Interleaved thinking is the reasoning Claude does between tool calls. Your prompt can steer it, just as it can steer the thinking that happens before Claude responds. A typical use is asking Claude to evaluate what a tool returned before it picks the next step:

```text
After receiving tool results, carefully reflect on their quality and determine optimal
next steps before proceeding. Use your thinking to plan and iterate based on this new
information, and then take the best next action.
```

Reflection after tool use is one of the areas where thinking helps most. Adaptive thinking (`thinking: {type: "adaptive"}`), supported on Claude 4.6 and later models and Claude Mythos Preview, is recommended for multistep tool use.